`user.define_outcome` and `user.message` are the two possible starting events for a scheduled run in Claude Managed Agents (beta), where a deployment creates a session on each cron firing. The default for choosing between them matches the one for sessions. `user.define_outcome`, with a drafted starter rubric, begins a job that has one deliverable, such as a dataset, the weekly report or a compliance scan's findings file. `user.message` begins a job that is conversational or has no checkable output.